Timing matters when cleaning up a host after switching Claude Desktop SSH remote sessions to a preinstalled remote server and Claude Code. Suppose a pilot device has `sshHostProgramsPreinstalled` on while other devices that reach the same host don't: it's too early to delete the home-directory copies. It's also too early while any work is running from them. Once all connecting devices have the key on and that work has ended, SSH users, not root, can clear their own copies from `~/.claude/remote/srv/` and `~/.claude/remote/ccd-cli/`.